A data engineer, Kwame, has a script that reads a variable naming the region to query. It works on his machine, yet the variable is missing when Claude runs the script as part of a project task, although the value is committed in the repository's settings.

He set it under `env` in `.claude/settings.json`. Claude Code Projects (public beta) runs tasks in cloud threads, which are cloud sessions, and those threads do not apply a repository's `env` setting.

To give shell commands an environment variable, Kwame sets it in the cloud environment, the configuration that determines which environment variables threads have. Every new cloud thread starts in the project's cloud environment, and he picks which environment the project uses in **Project settings > Environment**.